**Memo to a six-language team: one Claude API tool, several ways to get its schema**

Our services call the Claude API from Python, TypeScript, Java, Go, Ruby and PHP, and each will expose the same `get_weather` tool. Whatever the language, a user-defined tool needs a `name`, a `description` and an `input_schema` written in JSON Schema. For this tool the schema has `"type": "object"`, a string `location` described as "City and state, e.g., San Francisco, CA", an optional string `unit` limited by `"enum": ["celsius", "fahrenheit"]`, and `"required": ["location"]`.

Where that schema comes from depends on the SDK. The Tool Runner, a beta feature of the Claude SDKs, generates it automatically in five of our languages:

| SDK language | Schema comes from |
|---|---|
| Python | function signatures |
| TypeScript | Zod schemas |
| Java | annotated classes |
| Go | `jsonschema` struct tags |
| Ruby | `BaseTool` subclasses |
| PHP | written by hand |

PHP is the exception. Its `BetaRunnableTool` generates nothing: the developer supplies the raw JSON schema, and the class wraps a run closure around it. The PHP group should therefore type out the schema above. Anyone who takes the manual tool-use approach, or works in an SDK without tool runner support, uses the same raw format.

One item needs agreement across all six groups, which is the description text. Claude uses it to decide when the tool should be called, so a short label will not do. Please write a detailed description that states the occasion for calling, in the style of "Call this when the user asks about current prices or recent events", and keep it consistent between services.